When a skill in the Corporate Counsel Plugin (`corporate-legal`, from Anthropic's claude-for-legal repository) falls back on a default that the user ought to adjust, it points that out. Three responses are open: telling a skill to record a new position, opening the file and editing it by hand, or running setup again with `/corporate-legal:cold-start-interview`. The file that gets better through use in this way is the practice profile, stored at `~/.claude/plugins/config/claude-for-legal/corporate-legal/CLAUDE.md`.